# Pairing session: porting a multi-turn chat service to Claude Opus 5.6

Two engineers are reading a Python chat backend that calls the Messages API and is about to switch to `claude-opus-5-6`.

**Mara:** This helper shortens old user messages before each request. We also send the model's thinking blocks back on later turns. Is that combination safe?

**Devin:** No. When a Claude Opus 5.6 request includes thinking blocks from previous responses, the earlier turns have to stay unchanged. Rewriting them can return a 400 error, so the helper can't edit those turns.

**Mara:** Next, the display code takes the first item in `response.content` and shows its text.

**Devin:** That assumes text comes first. Claude Opus 5.6 can lead with `thinking` blocks, so select by type:

```python
for block in response.content:
    if block.type == "text":
        print(block.text)
```

**Mara:** We finish `messages` with a short assistant turn containing "Summary:" so replies open the same way.

**Devin:** That is a prefill, an assistant turn we begin on the model's behalf. A Claude Opus 5.6 request must not end with one, and it can get a 400 error if it does. Delete it.

**Mara:** The config file sets `temperature` for the casual persona and `top_p` for the formal one.

**Devin:** Both go, and search for `top_k` too. Claude Opus 5.6 requests have to omit all three sampling parameters, with a 400 error as the possible result of sending them.

**Mara:** Then the patch has four parts: stop editing history, loop over blocks by type, drop the prefill and remove the sampling fields.